**Q: My agent harness tidies up history between calls, rewriting old messages so they're shorter. Any catch if I keep doing that with Claude Fable 5.2?**

There is one, and its name is preserved thinking. On Claude Fable 5.2 (`claude-fable-5-2`), editing earlier turns of a conversation invalidates thinking blocks, the parts of a response that hold the model's thinking. Rewriting an old message to shorten it is an edit to an earlier turn, so your cleanup step falls under this rule.

Disabling thinking isn't a way around it, because adaptive thinking is always on for Claude Fable 5.2 and can't be turned off. To avoid invalidating thinking blocks through edits, leave the earlier turns as they are.